Hannah, chief of staff to a sales vice president, is assembling a review packet from several reps' customer plans. She needs to know in advance how each document will be organized.

Plans from the Common Room plugin's `generate-account-plan` command, in Anthropic's `anthropics/knowledge-work-plugins` repository, follow one output template. Under the title `## Account Plan: [Company Name]`, its headings run in this order:

```
### Executive Summary
### Account Overview
### Stakeholder Map
### Engagement Analysis
### Recent News [If web search was run]
### Opportunities
### Risks
### Prioritized Action Items
```

Recent News is conditional. It appears only if web search was run, and it gives the findings with sources and dates. Hannah should also expect shorter plans for some accounts, because the command tells Claude to cover only the sections with real data when Common Room returns sparse data.